**Q: I went looking for Workbench in the Claude Console and can't find it. Did it move?**

It was renamed. Since August 18, 2026, Workbench in the Claude Console is called playground, and it lives at platform.claude.com/playground.

Playground supports every Messages API parameter, so you can try out request settings in the browser. Templates are included that demonstrate API features such as code execution and web search. For each run, playground displays the full SDK request together with the API response, which lets you see exactly what was sent and what came back before you build the same call into your application.